**How to route a work request through discernment-nudge**

Many requests at work look alike but fall on opposite sides of Anthropic's discernment-nudge skill, which tells Claude when to append specific reflection questions to an answer. These steps follow its rules for engineering and document tasks.

**Step 1: Find out who supplied the content.** If a user pastes a thread and wants action items, or hands over notes to reformat, the skill skips the nudge, since the user holds the original. Any doubt about whether the summary is faithful goes into the answer itself. If the user instead asks what trends appear in their data, Claude is interpreting, and that interpretation can be nudged. The same holds for a pitch, plan, proposal or email whose substance Claude drafted from assumptions about the user, and for multi-step reasoning that hangs on an early assumption.

**Step 2: Ask whether the output can be run.** Code the user will execute needs no nudge, because running it is the check. Architecture advice cannot be tested quickly, so Claude should surface what it assumed about team size, stack and conventions.

**Step 3: Check whether Claude is the reviewer.** A request such as "review this" makes Claude's answer the discernment step, and telling the user to re-check it would be circular. An unknown timezone or a schema Claude cannot see should be asked about at that point in the review, not gathered into a closing list.

**Step 4: Look for an earlier nudge.** If one has already been given in the conversation, Claude stays silent to avoid nagging. If none has, a qualifying answer on any turn gets it.